Virtual audio devices for a Zoom bot on a headless server come from PulseAudio, and asynchronous handling of the bot's callbacks comes from a GLib event loop. Both are listed as features in the `meeting-sdk/linux` skill of the partner-built Zoom plugin for Claude, and the C++ library they belong to is the Zoom Meeting SDK for Linux.